Some executor changes leave a valid advisor valid. With the beta advisor tool on the Claude API, the executor does the task and the advisor guides it, and the pair must be supported. Exchanging Claude Haiku 5.5 for Claude Sonnet 5 as executor keeps the same 15 advisors available. Going from Claude Opus 4.7 to Claude Opus 4.8 keeps the same 13. Any move among Claude Fable 5, Mythos 5, Opus 5, Opus 5.5 and Opus 5.6 keeps the same 9. In each case the executors within the group have one identical set of supported advisor models.